# Troubleshooting: Claude Code exits with `Bus error` on Linux

**Symptom.** A Claude Code session that was working stops abruptly, and the Linux shell prints `Bus error`. The home directory is on network storage, such as an NFS home mounted on several machines.

**Cause.** Claude Code reads portions of its own executable from disk throughout a session. If that file is truncated or deleted while the session runs, the session crashes.

**Check for native installer cleanup.** The native installer prunes `~/.local/share/claude/versions/` without being asked. It preserves the version the launcher points to, any version that a session on the same machine is running, and the two newest versions. Anything else can be deleted. If that directory is shared, a session on a different machine that runs one of the deleted versions loses its binary.

**Check for an npm auto-update.** An automatic update of an npm installation on one machine upgrades in place and removes the binary that sessions elsewhere are using.

**Fixes.**

1. Move the binary to each machine's local filesystem, using a Linux package manager or your own deployment tooling. Switching between a per-user npm prefix and the native installer's default directory does not achieve this, because both live in the home directory.
2. Set `DISABLE_UPDATES` and install new versions with your own tooling. `DISABLE_AUTOUPDATER` by itself is insufficient, since `claude update` and `claude install` remain available to users.
3. Consider a custom launcher. With one, Claude Code retains every installed version, and cleanup becomes your job.